**Forum answer: "Every pending call came back with `is_error` and I never interrupted"**

> I use async tools in Claude Managed Agents (beta header `managed-agents-2026-04-01`). After a `session.error`, all of my scripts' open calls got results with `is_error: true`. I thought scripts kept going after a failed turn.

With async tools, the agent's scripts make the tool calls, and those error results are how the server closes calls when it ends a script. Several things can end scripts, including the memory limit and the budget. Since yours followed a `session.error`, compare it with these errors, none of which counts as a stop:

1. The event ended the turn because of a safety check by Anthropic.
2. It was an `exhausted` error (its `retry_status` has that type) raised because the thread isn't allowed to run or isn't allowed to use its model.
3. It was an `exhausted` error on a subagent's thread, raised because the Messages API couldn't accept an image, a document, a URL, or a file.

At each of these, the thread's scripts end and their calls close, even the calls that were waiting on you. The list gives examples and isn't complete.

Check the thread before you settle on the third item, because it's limited to subagents. On the primary thread, an error about an image, document, URL, or file is a stop. So are both causes of `model_request_failed_error` that the Managed Agents errors page lists, since each is an `exhausted` error from a model request. After those stops, your next message leaves scripts open.

Answering a closed call won't change it. If you run a self-hosted sandbox, note that a worker can still run a call that the server closed, so a closed call doesn't guarantee that the action was prevented.